**The default `@claude` trigger phrase overlaps with Claude Code Review**

The Claude Code GitHub Action uses `@claude` as its default trigger phrase, the text in a comment that starts the Action. Claude Code Review's command `@claude review` contains that same text. In a repository that has Code Review turned on and also runs the Action in interactive mode with the default phrase, commenting `@claude review` starts the Action in addition to the review.